The museum's collections assistant has a care sheet for every material it stores: textiles, bronze, parchment, lacquer and about thirty more. Its developer wrote a keyword matcher that picks which sheet to paste into the prompt, and he's tired of maintaining it.

On-demand file access in Agent Skills can replace the matcher. A Skill is a directory on Claude's virtual machine, and it can include dozens of reference files. Claude reads only the ones that a task needs, in the same way that a task about sales would load just the sales schema. All other files stay on the filesystem and cost zero tokens.

He puts the sheets in one Skill directory and references them from `SKILL.md`, its main instructions file. When a curator asks `claude-opus-5-6` about parchment storage, the parchment sheet is the file that gets loaded.